Calling a method under `client.beta` is only part of using a Claude API beta from the Anthropic TypeScript SDK; the request also has to say which beta it wants. Each beta feature has a beta header that identifies it. For context editing, that value is `context-management-2025-06-27`. The header goes into an array passed alongside `model`, `max_tokens` and `messages`:

```typescript
const client = new Anthropic();
const reply = await client.beta.messages.create({
  model: "claude-opus-5-6",
  max_tokens: 1024,
  messages: [{ role: "user", content: "Draft a test plan." }],
  betas: ["context-management-2025-06-27"]
});
```

That array is the `betas` field.